**The three pausable event types: `agent.tool_use`, `agent.mcp_tool_use`, `agent.custom_tool_use`**

`agent.tool_use`, `agent.mcp_tool_use` and `agent.custom_tool_use` are the tool-use events of Claude Managed Agents, a beta reached over raw HTTP with `anthropic-beta: managed-agents-2026-04-01`. Each of the three can arrive paused for approval. The marker is identical across them:

```json
"evaluated_permission": "ask"
```

An event carrying that value describes a call that waits until the client answers it. The answer is a `user.tool_confirmation` event that names the paused event's `id` in `tool_use_id` and sets `result` to `allow` or `deny`.